A Rust program that awaits a `list()` call against the Claude API receives one page only, so further results are missing when more pages exist. To get them all, let the `anthropic` crate (the beta Rust SDK) do the fetching: replace the `.await` after `list()` with `.auto_pager()`, and call `try_next().await?` in a loop on what it returns.